Creating, listing, inspecting and deleting chats in Anthropic's minimal Claude Agent SDK chat demo is done over REST. A new chat comes from `POST /api/chats`, and the full list comes from `GET /api/chats`. For one particular chat, `GET /api/chats/:id` returns its details, `GET /api/chats/:id/messages` returns its messages, and `DELETE /api/chats/:id` removes it. Those five routes form the REST API of Simple Chat App in the GitHub repository anthropics/claude-agent-sdk-demos.